`too_many_requests` and `invalid_tool_input` are two `error_code` values reported by the tool search tool, the Claude API's server-side tool for discovering deferred tools. The first means that the rate limit for tool search operations was exceeded. The second means that the search input was invalid, as with a malformed regular expression or a regex pattern beyond the 200-character limit. Both appear in a `tool_search_tool_result_error` object inside an HTTP 200 response body.